**Q: Forgot to write `plugin.json`. What name does my plugin get with `--plugin-dir`?**

It gets the name of its directory. When you load a plugin with `--plugin-dir` and it has no manifest at `.claude-plugin/plugin.json`, Claude Code names the plugin after the directory it lives in. With this command and no manifest, the plugin is called `my-first-plugin`:

```bash
claude --plugin-dir ./my-first-plugin
```

The name matters because plugin skills and agents carry the plugin name as a prefix. To set it yourself, add the manifest with its required `name` field, which shouldn't contain spaces. The rule differs when `--plugin-dir` points at a folder of several plugins (Claude Code v2.1.265 or later): subfolders without a manifest are skipped.